**Our Claude bill is climbing. Which savings cost nothing in quality, and which ones make answers worse?**

Claude Platform's cost levers fall into two groups. The free wins reduce spend while output quality stays the same: prompt caching, token hygiene (trimming tokens you don't need), auditing your prompt against the model you actually run, and batch processing. The tradeoffs swap cost for intelligence: which model you choose, the effort level, output caps and session budgets, an elapsed-time clock shown to the model, and architectures that combine several models.

Picture a frontier where spending buys intelligence. Free wins carry your workload toward that frontier, and only tradeoffs move it along the line. For both groups, a workspace spend limit acts as the backstop.